Anthropic's Founder's Playbook describes the traditional startup growth arc, the assumed path from idea to scale, as validate → raise → hire → build → raise again → grow → hire more → repeat. The 2026 guide argues that this assumption has changed. In its view, AI has erased the expectation that each new phase in the startup lifecycle requires a bigger team, a different skill set and a fresh funding round.